**`system-openssh` with the Microsoft Store version of Claude Desktop**

`system-openssh` is the `sshTransport` value that makes Claude Desktop from the Microsoft Store connect with the device's OpenSSH client. Without it, the built-in SSH client connects. With this value, the Store app can't ask for a password, a one-time code, or a key passphrase, so use a sign-in method that needs no prompt, such as a key held by the SSH agent. It also can't ask about a host key that isn't on record, so users should connect to each host once from a terminal before adding it in the app.